A few days is the stated aim for triaging a bug report filed against anthropics/claude-cookbooks. Cookbook proposals get no fixed window: review happens periodically, and a complex one may need more time. For quicker answers to questions, Discord's community is suggested, while CONTRIBUTING.md explains how pull requests are reviewed. The Claude Cookbooks Issue & Contribution Guidelines set out these expectations.